After joining a team that works in a different AWS location, a contractor named Dmitri finds that his Claude Code setup on Amazon Bedrock has trouble reaching the model he used before. He suspects the region but has only been guessing at values.

Three steps cover region issues. He first checks model availability with the AWS CLI, replacing `your-region` with the region in question:

```bash
aws bedrock list-inference-profiles --region your-region
```

The command needs the `bedrock:ListInferenceProfiles` permission. Next, he sets `AWS_REGION` to a supported region, such as `us-east-1`. In Bash or Zsh:

```bash
export AWS_REGION=us-east-1
```

Finally, he considers inference profiles, the Amazon Bedrock resources that the first command lists, for cross-region access. If the error he sees reads "on-demand throughput isn't supported", he specifies the model as an inference profile ID.